Port 27182 is where Fusion MCP Server, the local server enabled in the Autodesk Fusion desktop app, runs unless someone has changed it. For the Claude for Manufacturing plugin, moving the server to another port adds one more setup step, recorded in the Fusion row of the `known-systems.md` table. A user who switched away from 27182 must set `FUSION_MCP_PORT`.